At a pottery studio that streams lessons, the instructor's nephew is writing a Windows meeting app and wants it to manage the webcam on the instructor's own desk, not anyone else's camera.

The Zoom Meeting SDK offers `ICameraController` for this. It is a Windows-only helper that gives device-level control of the local user's camera. The app obtains it with `GetMyCameraController()` on the `IMeetingVideoController`, inside an `#if defined(WIN32)` block.

```cpp
#if defined(WIN32)
IMeetingVideoController* videoCtrl = meetingService->GetMeetingVideoController();
if (!videoCtrl) return;

ICameraController* cameraCtrl = videoCtrl->GetMyCameraController();
if (!cameraCtrl) return;
#endif
```

The Zoom plugin's advanced video guide adds a warning: the interface details of `ICameraController` depend on the SDK version, so the headers should be checked. The nephew therefore opens the headers of the SDK version he has installed before writing calls against `cameraCtrl`.